A planetarium's show-programming workstation has an enormous display, and the agent that lets Claude arrange cues forwards captures at native resolution. The developer expected the library to shrink them, yet the session dies on an image rejection.

The computer toolset, in beta in the Python and TypeScript SDKs, never reads or resizes an image. The Claude API rejects any image over the model's limits, and that rejection ends the run. Resizing is the job of the driver, the developer's `BetaAbstractComputerToolset20260801` subclass, and it applies to each `screenshot` image and each `zoom` image.

Long cue-programming sessions add a second condition. One request can come to hold more than 20 images, and the API then holds each of them to a stricter limit. Once screenshots are smaller than the display, the driver also has to convert Claude's points to display pixels.